Dana owns a small shop that sells hand-dyed yarn, and she wants to advertise on Reddit without leaving the Claude conversation where she already plans her marketing. Her worry is control: she does not want an assistant altering a live campaign before she has seen the change.

Reddit Ads by Markifact addresses both points. It is a plugin listed in the Claude marketplace, and its listing describes its purpose as "Create, manage and report on Reddit Ads in Claude." That covers three jobs Dana has in mind: setting up new advertising, adjusting what is running, and checking results.

On the question of control, the listing states, "Every change waits for your approval." In practice, a new campaign or an edit that Dana requests through the plugin is held until she approves it, so the decision on each change stays with her.